**Lab notebook: setting up a timer for message threads on the Claude API**

*Monday.* The goal is to time a message thread, where each call after the first (a "continue") uploads only new messages. My plan of replaying isolated requests fails, because every continue needs the ID of the last response. I will run whole conversations, either on our eval set or through the application's own timing. Caching is on in both versions.

*Tuesday.* Two flaws turned up in the harness. The clock started once the request had been sent, and the runs used the office network. Upload time is what a thread removes, so both flaws hide the effect. The clock now starts before sending, and runs go over production's uplink.

*Wednesday.* Seconds scatter widely between runs. Request bytes vary far less, so each logged call now records both. This Python function summarizes our own log records for one conversation:

```python
def summarize(calls, large_bytes):
    later = calls[1:]  # failed continues and retries stay in
    return {
        "ttft_seconds": [c["ttft"] for c in later],
        "bytes_per_call": [c["request_bytes"] for c in later],
        "large_requests": sum(c["request_bytes"] >= large_bytes for c in later),
    }
```

Time to first token (TTFT) is read over calls after the first, with failed continues and retries counted in.

*Thursday.* The `large_requests` count matters for a specific reason. When a continue can't go on, the whole conversation is sent again, which is slower than using no thread at all. An SDK helper may perform that resend, or drop the thread, without an error reaching my code. An empty exception log is therefore no evidence of success. The count will be reported beside every timing.